**MCP features Claude doesn't yet support**

Resource subscriptions, sampling, and advanced or draft capabilities are Model Context Protocol (MCP) features that Claude doesn't yet support. The advanced-or-draft category has two exceptions: Skills over MCP and file transfers. A developer building an MCP server for Claude shouldn't create a feature that depends on any of the unsupported items.